**Availability in plain prose: status, platforms, models and data for Managed Agents outcomes**

Outcomes let a Claude Managed Agents session work toward a described result, with a grader evaluating each attempt against a rubric. Four conditions determine where and how the feature can be used.

Its release status is beta, and its beta header is `managed-agents-2026-04-01`.

Three platforms offer it: the Claude API, Claude Platform on AWS, and Claude Models on Google Cloud (Anthropic managed). The status is beta on each of them, so changing platform among these three does not change the maturity level.

The supported models fall into five families. In the Opus family they are claude-opus-5-6, claude-opus-5-5, claude-opus-5, claude-opus-4-8, claude-opus-4-7, claude-opus-4-6 and claude-opus-4-5-20251101. The Sonnet entries are claude-sonnet-5-6, claude-sonnet-5-5, claude-sonnet-5 and claude-sonnet-4-6. Haiku has two: claude-haiku-5-5 and claude-haiku-4-5-20251001. For Fable the list is claude-fable-5-2, claude-fable-5-1 and claude-fable-5, and for Mythos it is claude-mythos-5-2, claude-mythos-5-1, claude-mythos-5 and claude-mythos-preview. Two of these identifiers end in a date, claude-opus-4-5-20251101 and claude-haiku-4-5-20251001.

The last condition concerns data. A session is a stateful resource, whether or not it runs an outcome, and its transcript stays stored until you delete it. Managed Agents is not eligible for zero data retention (ZDR). One exception applies, which is self-hosted Managed Agents under Legacy ZDR.